Vision is Claude's ability to read images sent as input, and every Claude model has it. A developer who wants an image analyzed picks a model the same way as for a text task, because the lineup contains no separate vision-only model. Models such as `claude-opus-5-6`, `claude-sonnet-5-6` and `claude-haiku-5-5` all accept images, which are supplied to the Messages API as `image` content blocks.